**`url` sources in worker tool results**

A `url` source, which refers to an image or document by web address, isn't accepted in tool results that come from workers on a self-hosted Claude Managed Agents server. When a worker submits a tool result containing one, the server responds with a `400` error. Workers therefore have no way to hand back images or documents by URL.